Text fragments for different content blocks of one message have to be kept apart while a Claude Managed Agents (beta) reply is previewed with event deltas. Knowing the message is not enough, so each fragment names its block too:

```json
{
  "type": "event_delta",
  "event_id": "sevt_01abc...",
  "delta": {
    "type": "content_delta",
    "index": 0,
    "content": {"type": "text", "text": "Here is the summary"}
  }
}
```

An accumulator opens a new entry the first time it sees an index and appends `delta.content.text` from then on. Its key is the pair `(event_id, delta.index)`.